**Q: I like launching Claude Code from my own terminal app while my editor is open next to it. Is there a way to make them link up without me doing anything each time?**

Turn on `autoConnectIde`. It is a Boolean global config key, `false` by default, that makes Claude Code connect to a running IDE automatically when you start it from an external terminal. Set it in `~/.claude.json`, since Claude Code ignores it in `settings.json`:

```json
{
  "autoConnectIde": true
}
```

Leaving it `false` only stops the automatic connection from an external terminal. Claude Code still connects when you run it inside a VS Code or JetBrains terminal, or when you start it with the `--ide` flag.